**Q: Our support team and our platform team work very differently. Can Claude in Slack pick up each team's own way of doing things?**

Yes, that's what Claude Tag Bundles are for. A Bundle gives Claude tools in whichever Slack channels and workspaces it's attached to. It can also load plugins into Claude's sessions, and those plugins add components such as skills, hooks, and MCP servers. With the right plugins in the Bundle attached to each team's channels, Claude has that team's workflows in Slack.

You can manage a Bundle's plugins from your own systems through the Claude Tag API, which is in beta (header `experimental-claude-tag-2026-10-21`) and limited to Claude Enterprise organizations.